# How to Trace a Claude Tag Channel's `model` and `reply_mode` with Terraform

The `anthropic_beta_claude_tag_slack_channel` data source in the Anthropic Terraform provider (public beta) reads a Slack channel set up for Claude Tag and reports which settings level supplies each of its values.

**Step 1: read the channel.** The `find_one_by` attribute looks the channel up by Slack's identifiers. Setting `include_inherited` to `true` makes `settings` hold what applies in the channel, with every member of `sources` naming the level a value comes from.

```hcl
data "anthropic_beta_claude_tag_slack_channel" "example" {
  find_one_by = {
    slack_workspace_id = "T0123ABCD"
    slack_channel_id   = "C0456EFGH"
  }
  include_inherited = true
}

output "model_source" {
  value = data.anthropic_beta_claude_tag_slack_channel.example.sources.model
}

output "reply_mode_source" {
  value = data.anthropic_beta_claude_tag_slack_channel.example.sources.reply_mode
}
```

**Step 2: find the level.** The first output names the origin of the `model` value in `settings`, and the second does so for `reply_mode`. Each is read-only and has a nested attribute per level, six in all: `default`, `slack_channel`, `slack_default`, `slack_grid_channel`, `slack_parent_channel` and `slack_workspace`.

**Step 3: read the identifier.** At the `slack_channel` level, the read-only string `slack_channel_id` gives the channel's identifier, which begins with `slch_`. This differs from the `slack_channel_id` passed to `find_one_by` above, which is Slack's identifier.

At the `slack_grid_channel` level, the identifiers sit one layer deeper, in an attribute named `slack` that holds Slack's own identifiers for the channel under that other workspace. There, `channel_id` begins with `C` or `G` (for example `C0456EFGH`), and `workspace_id` begins with `T` (for example `T0123ABCD`).